Puzzled that some customers' requests still run in the old workspace, the developer of a bug-report summarizer retraces the afternoon: she saved a new workspace setting in the Claude Console, and a scheduled job renewed tokens a minute later.

The timing explains it. In Linked billing, a beta feature of the Claude API, the app's default workspace is where requests with customers' own access tokens run. A change to it needs a few minutes to reach `auth.claude.com`, and a refresh during that wait can return tokens that still run in the earlier workspace.

The correct order is to save the change, wait a few minutes, and then refresh the OAuth tokens of every customer who has a refresh token. Customers without one approve again with the same scope. The earlier workspace must stay unarchived until then, because archiving revokes its customers' OAuth tokens.